`k12-check-for-understanding`, the math formative-check skill in the anthropics/k12-teacher-skills repository on GitHub, is licensed under Apache-2.0. Its copyright, dated 2026, is held by Anthropic, PBC and by Learning Commons. The `license` field in the skill's frontmatter states this and points to the LICENSE and NOTICE files for the complete terms:

```yaml
license: "Copyright 2026 Anthropic, PBC · Copyright 2026 Learning Commons · SPDX-License-Identifier: Apache-2.0. Complete terms in LICENSE and NOTICE."
```